**A values change that won't apply months after install**

An install of self-hosted Claude Managed Agents goes smoothly on a GKE cluster at 1.36.3-gke.1767000 or newer, and later `helm upgrade` on the sandbox chart is refused. Check the client tool's version. This pattern, a working install followed by a possible refusal to upgrade, belongs to one range that should be avoided on those GKE versions: Helm 4.0.0 up to and including 4.1.0.